A support team lead named Oswaldo is reconstructing what happened in a remote session with Claude. He remembers that a teammate shared a screenshot partway through, yet the record he pulled shows no picture, and it shows none of the assistant's reasoning either. He wonders whether his download was incomplete.

The gaps match how the Claude Compliance API works. Its "Retrieve remote session messages" endpoint, `GET /v1/compliance/apps/sessions/remote/{claude_remote_session_id}/messages`, returns a transcript made of user prompts, assistant responses, and tool calls and results. Two kinds of content are left out: thinking blocks and images are not included.

Oswaldo can therefore follow what the teammate typed, what the assistant answered, which tools were called and what those tools returned. The screenshot and any thinking blocks won't appear in the transcript, and repeating the request won't add them.